A harness may rewrite history in several ways at once, such as truncation, a growing tool list and a stripped per-turn reminder. On Claude API models with preserved thinking, like Sonnet 5.5+, each of these can invalidate thinking blocks. The migration fixes them one diff per cause, then compares how many conversations break, and at which turn they first break, against the numbers from before that diff. To order the list, it counts how many turns of reasoning every cause destroys, a measure called reasoning lost.